**Which header is optional when deleting a project document?**

A request that permanently deletes a project document through the Claude API's Compliance API has two headers in its header list, and one of them is marked optional. The optional one is `x-api-key`, typed as an optional string. The other is `anthropic-version`, typed as a string with no optional marking. Both belong to the Delete project document endpoint, which is reached with the DELETE method at `/v1/compliance/apps/projects/documents/{document_id}`.